**Does the Claude app work on iPad?**

*Everything I see calls it "Claude for iOS," so I figured it was iPhone-only. I do most of my reading and writing on an iPad, though. Am I out of luck?*

You're not. The Claude for iOS app supports iPadOS 18.0 and above, alongside iOS 18.0 and above on iPhone. On an iPad running iPadOS 18.0 or later, find it in the App Store by searching for "Claude by Anthropic" and select "Get". If it doesn't appear, the cause may be an unsupported operating system version, an unsupported device, or an unsupported region.